**I never turned thinking on, so editing an old message in my tool runner conversation can't affect thinking blocks, correct? I'm seeing a 400.**

That assumption doesn't hold on Claude models with preserved thinking. On those models, editing an earlier message, the system prompt, or the tools invalidates the thinking blocks that come after the edit. The following request can be rejected with a 400 error, and this can happen even though you never requested thinking.

Avoid altering anything that the SDK tool runner (the beta helper that loops over Claude's tool calls) has already sent. To shorten the history, compact the conversation. To change a tool result, do so before it's first sent, in SDKs that allow it.